**Q: Should I put an `if` check at the top of my MCP tool in case someone passes a latitude of -200? I'm writing it in Python.**

A `Field` constraint on the parameter covers that case. With the Python SDK for the Model Context Protocol (MCP), declare the allowed range in the signature:

```python
latitude: Annotated[float, Field(ge=-90, le=90, description="Latitude of the location")]
```

Constraints such as `ge=-90` become part of the tool's input schema, the description of the arguments it accepts. A call that violates them is rejected by the SDK before the tool's code runs, so -200 never reaches your function. String limits work the same way: the `get_alerts` tool in the MCP weather server tutorial puts `min_length=2, max_length=2` on its two-letter state code. That tutorial requires Python MCP SDK 2.4.0 or higher.